A colleague left five unlabeled strings in a handover note for a concert venue's setlist-blurb writer, and the developer inheriting it must work out where each goes in the Kubernetes setup. They are Workload Identity Federation (WIF) IDs for the Claude API, and their form identifies them:

- `fdis_...` is a federation issuer and fills `issuer_id` in a federation rule.
- `fdrl_...` is a federation rule and goes in the pod's `ANTHROPIC_FEDERATION_RULE_ID`.
- `svac_...` is an Anthropic service account, used for `ANTHROPIC_SERVICE_ACCOUNT_ID` and the rule target's `service_account_id`.
- `wrkspc_...` is a workspace, used for `ANTHROPIC_WORKSPACE_ID` and the rule's `workspace_id`.

The fifth string has no such prefix. A value shaped like `00000000-0000-0000-0000-000000000000` is a UUID, the form in which the organization ID is written in `ANTHROPIC_ORGANIZATION_ID`.